**Which TypeScript Agent SDK version Opus 4.7 needed**

Developers who wanted to run their agents on the Opus 4.7 model through the Claude Agent SDK for TypeScript faced a version requirement. Access to the model was tied to the release that introduced it, and that release's note described its SDK version as required for using Opus 4.7. The release in question was 0.2.111.